**Questions about `expiresAt` in the Anthropic PHP SDK**

`expiresAt` is the property of a Claude Files API file object that reports when the file expires.

*How does a file get an `expiresAt` value?* The upload sets it through `expiresInSeconds`. This call gives the file one day and prints the resulting time:

```php
use Anthropic\Core\FileParam;

$temporary = $client->files->upload(
    file: FileParam::fromString($content, 'report.txt', contentType: 'text/plain'),
    expiresInSeconds: 86400,
);
echo $temporary->expiresAt?->format(DATE_ATOM), "\n";
```

*Why is there a `?->` before `format()`?* That is PHP's nullsafe operator. A file with no expiry has `expiresAt` equal to `null`, and the operator skips the method call in that case.

*Does a beta header change what comes back?* Yes. Through `$client->files` with no beta header, the field is `null` when no expiry exists. A request that still carries `files-api-2025-04-14` receives the field only for a file whose expiry was set.

*Is that header still needed?* No. The Files API has left beta, and PHP code calls `$client->files` without any beta header. The requirement is SDK version 0.43.0 or later. Older code that sends `files-api-2025-04-14` can be moved off it.

*Does the timestamp promise that the file is deleted by then?* It makes no such promise, since expiry is not a guaranteed-deletion control. Anyone who plans to depend on expiry for data handling should first read "File expiration" in Anthropic's Files API documentation.